Organizations that use a customer-managed encryption key see no tag values on their local sessions, and neither do Claude Enterprise organizations that aren't eligible for tags. The same happens to an individual Claude Code or Cowork session on a user's machine if its latest Claude API call was made in a claude.ai project or carried no tags. A report that counts untagged sessions can't separate these cases by the field alone, because the Claude Compliance API represents each of them as an empty `tags` object, `{}`.